Before introducing an AI helper to the staff of her nonprofit, Hannah wants a short list to put in the announcement so people know what kinds of questions they can bring to it. She doesn't want to promise more than it is built for or undersell it as a vacation calculator.

The policy-lookup skill, part of the human-resources plugin in Anthropic's knowledge-work-plugins repository, sorts its common policy topics into seven areas:

- PTO and Leave
- Benefits
- Compensation
- Remote Work
- Travel
- Conduct
- Growth

Hannah can use those seven headings as they stand. They show that the skill reaches well past time off, into pay, working location, business trips, workplace behavior and professional development. These are the common topics rather than a closed list, since the `/policy-lookup` command accepts any policy question asked in plain language.